Shutting off an MCP server's tools together with its skills takes a single permission rule in Claude Code. The rule is the server name with the `mcp__` prefix, placed in `deny`. For a server named `docs`, it reads:

```text
mcp__docs
```

The server's resources are a separate matter, and normal reads of them continue after this rule is in place. Blocking those reads means denying `ReadMcpResourceTool`, which affects every server and the supporting files of skills you allow.